Final-result reporting in `/claude-api hillclimb`, which tunes a Claude-powered app against a fixed eval, follows the way the eval cases were split:

- **Usual case:** the test-score delta of the baseline versus the winner.
- **No split:** the delta over the whole set, labeled **directional**.
- **Optional three-way split:** the held-back test slice is run at the end, on the baseline and the winner only.

The baseline is the starting version, and the winner is the best variant from the loop.